"It loads fine from my desk," says the developer of a comic-book archive's synopsis writer, whose Claude API logins began failing after a DNS migration. A desk inside the office network is the wrong place to test from.

The writer uses Claude Platform's Workload Identity Federation, in which Anthropic verifies a JWT's signature with the issuer's public key set (JWKS) before issuing a short-lived token. The test depends on the issuer's `jwks.type`:

- `discovery`: fetch `<jwks.discovery_base or issuer_url>/.well-known/openid-configuration` over public HTTPS on port 443, and confirm that its `jwks_uri` resolves.
- `explicit_url`: fetch the JWKS URL directly.
- `inline`: confirm that the signing key has not rotated since the keys were registered.

If an issuer whose keys are fetched rotated its key and began signing with it immediately, exchanges can fail for up to a minute while Anthropic's JWKS cache refreshes.